**Placing users on legal hold in Claude Desktop on 3P**

3650 days is the retention value to use for a legal hold in Claude Desktop on 3P (Claude Desktop with inference routed through a third-party provider). The admin applies it to all three retention periods, chat, Cowork, and Code, for the users the hold covers. Retention and legal hold are among the device data choices to settle before a pilot when migrating from Claude Enterprise. A separate setting, `sessionRetentionHold`, will no longer function as of December 17, 2026.